An interior-design app uses an agent on the Claude API to assemble room plans. Midway through, the agent often needs the customer to choose among three paint colors. It currently prints the question to a console through a shell command and carries on before anyone replies.

Actions that benefit from custom UI are candidates for a dedicated tool, one defined for that single action in place of bash. The harness, meaning the app code that handles Claude's tool calls, then recognizes the call and reads its typed arguments, so it can draw a suitable interface.

Claude Code offers a direct precedent. It promotes question-asking to a tool so that the question can render as a modal, present options, and block the agent loop until answered. The design app can follow the same pattern: show the three colors in a dialog and hold the loop until the customer picks one.